Half-drafted, an email to Anthropic sits in the outbox of a developer who builds a car-parts lookup assistant. It asks Anthropic to stop storing the assistant's prompts. The assistant, however, reaches Claude entirely through Amazon Bedrock.

The place to look is Bedrock itself. On Amazon Bedrock, the cloud provider is the data processor, not Anthropic. Anthropic's arrangements include zero data retention (ZDR), which keeps prompts and responses from being stored at rest after the response returns, apart from legal and misuse exceptions, and HIPAA readiness, which allows retention with safeguards for protected health information. To find the equivalent controls, the developer consults Amazon Bedrock's own data retention and compliance policies.

Claude Platform on AWS is a different offering. There Anthropic is the data processor, ZDR is available on request, and HIPAA readiness is also available with its own requirements.